The associated-contacts check of `crm-autopilot`, a skill in Anthropic's small-business plugin, looks for people on recent emails or meetings who are not associated with the deal. It flags an email CC or meeting attendee whose domain matches an existing deal contact's domain but who isn't on the deal. The skill tells Claude to propose adding the missing contact or contacts, creating each one in the CRM first if they don't exist yet.